A regional sales director wants two things before a team meeting: the number and value of deals won each month, and a list of the accounts that opened opportunities after one rep worked them in September. The roi-attribution skill in the Common Room plugin sorts questions by shape, and these two get different kinds of answer.

Outcome counts and amounts, such as won or created opportunities broken down by month, type or stage, can be answered exactly. The question about one rep follows what the skill calls Path A. Path A takes the actions of one rep, one segment or one month and determines which accounts opened opportunities. Its result is attribution at the account level, so the director learns which accounts connect to the rep's actions.